Version "0.1.0" is where a new Claude Code plugin starts when it is built with the plugin-dev toolkit's guided workflow. That value sits in the manifest next to the plugin's name, a brief description and author details:

```json
{
  "name": "plugin-name",
  "version": "0.1.0",
  "description": "[brief description]",
  "author": {
    "name": "[author from user or default]",
    "email": "[email or default]"
  }
}
```

A README.md template follows. Two steps are conditional: a .gitignore, covering things like `.claude/*.local.md`, is written if needed, and a git repo is initialized when the directory is new. The file is `plugin.json`, written in Phase 4 of `/plugin-dev:create-plugin`.